**Rules for a hand-rolled conversation store**

*I keep history in my own database and rebuild `messages` for every Claude Fable 5.2 call. What do I have to get right so the reasoning isn't rejected?*

Send each `thinking` block back exactly as received, on every turn, including empty blocks. During a tool-use loop they go back together with the tool results.

Also treat the history as append-only. Editing earlier messages, rebuilding `system` or `tools`, or compacting on the client invalidates the thinking blocks after the change. Claude Fable 5.2 answers such a block with a 400 error, or the API drops it if `prefix_mismatch_behavior` is `"drop_block"`.

Because you build the array yourself, test your code against `claude-fable-5-2` for edits to earlier turns, and fix each `prefix_binding_mismatch` entry the test reports.